**Q: I just want to put a fixed notice in front of everyone using Claude Desktop on 3P. Do I really have to write and deploy a status line program for that?**

No. The status line in Claude Desktop on third-party (3P) shows text above the message box and depends on a program you install on each device, but two configuration keys cover notices:

- `banner` shows a notice across the top of the app window, with no program to install.
- `organizationAnnouncement` shows a message that each user can close, either on the start screen or in a dialog.

Pick `banner` for a notice across the top of the window and `organizationAnnouncement` for one that users can dismiss. Keep the status line for text that a program produces, such as budget used.